Claude Fable 5.1 supports per-message effort in the Messages API almost everywhere the beta is offered. The feature uses a `system` message to set a new effort level for later turns. For this model it is listed on the Claude API, Claude Models on Google Cloud (Anthropic managed and Google managed), Microsoft Foundry (hosted on Anthropic), Amazon Bedrock, Amazon Bedrock (`bedrock-runtime`) and Claude Platform on AWS. The single exception is Microsoft Foundry (hosted on Azure).